A proposed contract change sometimes goes beyond what the person reviewing it is allowed to approve. Anthropic's commercial-legal plugin (claude-for-legal repository) sends such a deviation to the right approver, with the request already drafted, through `/commercial-legal:escalation-flagger`. The team's playbook of standard positions can need revising too. After the plugin's deviation monitor flags positions for revision, the user accepts or turns down each pending update with `/commercial-legal:review-proposals`.